A university's IT developer is estimating the work of moving a department billing job off the legacy Claude Enterprise usage and cost reports. His draft ticket lists new credentials and a rewrite of the paging logic.

Both items can be removed. Moving to the Usage and Cost Analytics API (beta) adds one new header:

```
anthropic-beta: analytics-usage-cost-2026-08-24
```

These parts carry over from the Claude Enterprise reports unchanged:

- The key and the organization-level rate limit.
- The earliest date, the 456-day lookback and the 31-day span per request.
- The user `actor` fields, plus the metric and amount fields.
- The `data_refreshed_at` timestamp and the cursor rules for paging.
- The filter and dimension names and values, with two exceptions.

The exceptions are `user_ids[]`, which becomes `actor_ids[]`, and the Claude Tag product value, which becomes `claude_tag`. The response shape does change, so his ticket should keep time for the parser.